**My hourly Claude usage chart passes the current time as the end, and the hour in progress never shows up. Shouldn't the end round up?**

The Usage and Cost Analytics API (beta) rounds `ending_at` down, exactly as it does `starting_at`. Each end of the range moves back to a UTC bucket boundary, or back to the hour if you set no `time_bucket_width`.

Take `time_bucket_width=1h`. A `starting_at` of `2026-09-01T10:43:00Z` is read as `2026-09-01T10:00:00Z`, and an `ending_at` of `2026-09-01T15:43:00Z` is read as `2026-09-01T15:00:00Z`. The response therefore covers 10:00 to 15:00 UTC: you gain 43 minutes at the front and lose 43 at the back. Recent buckets can also be empty because their data hasn't arrived, so check `data_refreshed_at` in the response.